# Folding subagents into one loop: Anthropic's single agent loop kit

A multi-agent system, in the sense used here, places a router or orchestrator in front of specialist subagents. The alternative design is a single agent loop: one main agent that loads skills and tools on demand. Anthropic's single agent loop kit is a starter kit for moving from the first design toward the second. It lives in the GitHub repository anthropics/single-agent-loop-kit under the Apache-2.0 license, and it is a reference implementation that is not maintained and does not accept contributions. The kit accompanies an article on claude.com titled "Building agents: When to fold subagents into your main agent loop."

Despite its name, the kit does not assume that a single loop always wins. It measures. Every change is scored on the same eval (a set of test tasks used to score the system) before and after, and a subagent goes away only when the numbers say that its replacement holds.

The method has three stages.

**Measure.** The team finds the evals it already has, fills the gaps, and scores the system as it is today. When no eval exists, the kit builds one together with the user.

**Combine.** Subagents that always run together are merged.

**Fold.** Each remaining subagent is turned into a skill and tools in the main agent, one at a time, and the result is compared. Subagents that earn their own context are kept, and the main agent calls them as tools.

The score taken in the first stage is the baseline, the record of how the system performs before anything is merged or folded.